**Why the same tools show up in a terminal and in an editor**

Priya, a backend developer, linked her issue tracker on claude.ai and now sees its tools when she runs Claude Code in a terminal, in VS Code and in a JetBrains IDE. A script she built on the Agent SDK sees them too. She wants to know who delivers these tools and where she can control them.

The tools come from claude.ai connectors, which are MCP (Model Context Protocol) servers connected through claude.ai. In terminal, VS Code, JetBrains and Agent SDK sessions, Claude Code fetches them from claude.ai itself. Two things govern them there: Claude Code's own connector settings and the managed MCP configuration. Priya can therefore set this in any settings scope to turn off the connectors Claude Code fetches:

```json
{
  "disableClaudeAiConnectors": true
}
```

Cloud sessions and the desktop app's local and SSH sessions receive connectors by other routes, under different controls.